Before a user interacts with a Zoom Contact Center integration, its listeners or delegates should already be registered. The flow starts only in the following step, through `fetchUI`, through `startVideo`, or through the open/show path of the web SDK. That ordering is part of the lifecycle laid out for Claude by the Zoom plugin's skill `build-zoom-contact-center-app` in the anthropics/knowledge-work-plugins repository.